The `session.start` hook of Claude Code's diff mod, the plugin behind the `/diff` changes pane, binds the engine once and registers `/diff`. In a session where another `/diff` is listed, the plugin stays idle. The hook asks `vcs.detect` for the git root that the session's directory is under and keeps it through `/clear` and `/resume`, and it runs no git. For a resumed session whose turns edited files, it opens the pane as the first edit would.